`file_content`, the object that `client.files.download(...)` returns in the Anthropic Python SDK, has three methods for getting at a Claude Files API file. `write_to_file(path)` puts it on disk, `read()` returns bytes in memory, and `text()` returns text in memory. Both `read` and `text` are methods, so the parentheses are required. These are alternatives, and a script picks the one it needs:

```python
file_content = client.files.download("file_011CNha8iCJcU1wXNR6q4V8w")

file_content.write_to_file("output.txt")   # disk
# or: data = file_content.read()           # bytes
# or: body = file_content.text()           # text
```

Downloading is limited to files created by the code execution tool or skills, which excludes user uploads.